`renderTable(containerId, data, columns)` builds the sortable table in the build-dashboard skill, from the data plugin in Anthropic's anthropics/knowledge-work-plugins repository. Every entry in `columns` has a `field`, a `label` and, optionally, a `format`. A column that has a `format` sends its cell values through `formatValue`, the skill's value-formatting helper, while other columns show the raw value. The finished HTML, a table with class `data-table`, is assigned to the container's `innerHTML`.

```javascript
const value = col.format ? formatValue(row[col.field], col.format) : row[col.field];
html += `<td>${value}</td>`;
```